**Strict tool use and JSON outputs under customer-managed encryption keys**

Strict tool use (`strict: true` on a tool) makes a call match the tool's schema, and JSON outputs supply schema-valid JSON. Neither feature can be used with Claude Fable 5.2 by an organization that has customer-managed encryption keys. Tool calls are still obtainable there. Send `tool_choice` as shown, tell Claude explicitly which tool to call, and check the resulting tool input in application code.

```json
{"type": "auto"}
```